**Q: Our admins block PowerShell company-wide. I figured that's why Claude Code throws EUNKNOWN on background sessions. Am I right?**

On Claude Code v2.1.212 or later, no. On Windows, Claude Code launches its background service, which hosts background sessions, through PowerShell so that the service keeps running after you close the terminal. It picks PowerShell 7 if that is installed and Windows PowerShell 5.1 if it isn't. Should neither one be able to run, Claude Code falls back to starting the service directly, so a policy aimed only at PowerShell doesn't produce `EUNKNOWN`.

Your guess would fit versions before v2.1.212, which relied on Windows PowerShell 5.1 alone and failed when Group Policy blocked it.